**JPEG output in the Claude Cookbook zoom tool**

JPEG is the format in which the Claude Cookbook's Python zoom tool returns its magnified crops, chosen over PNG for reasons of size. Each tool result remains in the conversation, and each crop is enlarged to fill the model's image budget. A few such PNG crops of a detailed chart can exceed the Claude API's 32 MB request size limit, whereas JPEG keeps each zoom to a fraction of that. The crop `zoomed` is encoded with the recipe's base64 helper, whose default format is PNG:

```python
pil_to_base64(zoomed, "JPEG")
```